A design student is putting together a portfolio site and finds it flat and static: one typeface, a rigid grid, no movement. She wants to know which aspects of a design Claude would attend to with a design plugin installed.

The listing for Frontend Design, a plugin in the Claude marketplace, names key design areas that include these four. The first is thoughtful typography with unexpected font pairings. The second is orchestrated motion and scroll-triggered interactions, which are effects that respond as a visitor scrolls. Third comes spatial composition with asymmetry and grid-breaking elements, meaning items placed outside the regular columns of a layout. The fourth is visual depth, achieved through gradients, textures, and layered effects. Her single typeface falls under typography, her rigid grid under spatial composition, the lack of movement under motion, and the flatness under visual depth.